**Q: Is every decision about handing creative work to AI a one-off, or are there patterns I can learn to spot?**

There are patterns. Claude Academy's AI Fluency for Creative Work course observes that Delegation decisions, the choices about when and how to give work to AI, tend to cluster around five recognizable roles. The Delegation and Diligence lesson raises this point at its close. The lesson that follows it supplies the vocabulary for those five roles and asks you to consider where your own creative practice already sits among them.